**What to send when a blocked scan stops a promotion**

A new plugin build fails its content scan, so the CI job for a Claude Enterprise organization decides not to promote it. The job still has a request to make to the Plugins API: it states the version it wants members on, even if nothing appears to change. That ID has to be one the pipeline stored when it last set a version. The plugin's live value is unsafe to copy because a version saved in claude.ai might be sitting there.

```
POST /v1/organizations/plugins/{plugin_id}

{"served_version_id": "<the ID your pipeline stored>"}
```